**PagerDuty connector (Claude marketplace)**

The PagerDuty connector is an entry in the Claude marketplace on claude.com. Its listing describes it as the "Official PagerDuty-hosted MCP", where MCP stands for Model Context Protocol, and gives its scope in one line: "Manage incidents, services and on-call schedules". According to that description, PagerDuty itself hosts the MCP. The connector can be added to Claude, and its marketplace page carries an "Add to Claude" link for that purpose.